**Q: summary block → system msg → recent turns. valid order?**

No. A `role: "system"` message placed between the `compaction` block and the kept turns breaks the thinking in those turns. This applies to on-demand compaction on the Claude API (beta `compact-2026-09-04`), where the kept turns are the messages appended after the range that was summarized.

If you need a system message to re-declare instructions or tool changes that were summarized away, order the request like this:

1. The `compaction` block.
2. The kept turns, unchanged.
3. The new `user` turn.
4. The re-declaring `role: "system"` message, directly after that user turn.

It then stays in that position on later requests.